"Is the pattern template discarded once a request finishes?" a new hire asks while learning the code of a knitting-pattern app. The app uploaded its chart conventions once as a package and now references it whenever Claude builds a printable pattern. Nobody on the team had looked up the answer.

That package is an Agent Skill, and its data is kept. Agent Skills are not eligible for zero data retention (ZDR), and they are not eligible for HIPAA either. Skill definitions and execution data are retained according to Anthropic's standard data retention policy.

The status applies to both endpoints that the app touches:

- `/v1/skills`
- `/v1/messages` with `skills`

Referencing the Skill from a Messages API call is therefore treated the same way as working with it through `/v1/skills`. The new hire adds both lines to the onboarding notes, each marked as standard retention.